**Annotated listing: the create call for a research assistant that spawns itself**

The Python SDK call below defines a coordinator in Claude Managed Agents (beta). A coordinator is an agent that can delegate to other agents within one session. The SDK adds the `managed-agents-2026-04-01` beta header to `client.beta.agents.*` calls automatically, and multiagent needs no further header.

```python
agent = client.beta.agents.create(
    name="Research assistant",
    # (A)
    description="Researches a question end to end. A copy can be spawned to own one well-scoped sub-question.",
    model="claude-opus-5-6",
    # (B)
    system="You are a research assistant. When a request splits into independent sub-questions, delegate each to a copy of yourself, one self-contained task per copy, then verify and combine their reports. When a request needs dozens of sources read, start a workflow run that reads them in parallel and combines the findings.",
    # (C)
    tools=[{"type": "agent_toolset_20260401",
            "default_config": {"permission_policy": {"type": "auto"}},
            "configs": [{"name": "web_fetch", "enabled": True},
                        {"name": "web_search", "enabled": True}]}],
    # (D)
    multiagent={"type": "multiagent_20261001",
                "subagents": {"type": "enabled", "predefined_agents": [{"type": "self"}]},
                "workflows": {"type": "enabled"}},
)
```

**(A) `description`.** Two sentences carry two roles. One names the job the agent performs as a whole, and the other names the slice that a spawned copy is meant to own.

**(B) `system`.** After the opening role line, the prompt covers two situations. Independent sub-questions go out one per copy, and the coordinator verifies and merges whatever returns. A request that needs dozens of sources read starts a workflow run, the dynamic-workflow mechanism suited to work with many pieces.

**(C) `tools`.** Research needs the web, so `configs` enables `web_fetch` and `web_search` inside the `agent_toolset_20260401` toolset. Its `default_config` sets the permission policy to `auto`.

**(D) `multiagent`.** The roster, meaning the list of agents the coordinator may delegate to, is `predefined_agents`, nested under `subagents`. Its only entry here is `{"type": "self"}`. The `workflows` key sits beside `subagents` and is enabled, which is why (B) includes a sentence about runs.